A travel-planning MCP (Model Context Protocol) server written by Tomás asks the client's model to print "CALL: get_weather London" and then parses that line with a regular expression. The parser breaks whenever the wording drifts.

Real tool calling in sampling replaces this trick. Sampling lets a server request model output from the client with `sampling/createMessage`, and proposal SEP-1577 (created 2025-09-30) added two optional params to that request:

```typescript
tools?: Tool[]           // existing MCP Tool type
toolChoice?: ToolChoice  // new

interface ToolChoice {
  mode?: "auto" | "required" | "none";
}
```

Because `tools` reuses the existing MCP `Tool` type, Tomás has no new definition format to learn. His server runs the requested tool itself, then calls sampling again with the result. The client must declare `sampling.tools`, or the request throws an error. SEP-1577 is a Final, historical record; the current specification is authoritative.